A technical writer maintains a very long set of instructions for a company assistant and fears that trimming it will throw away hard-won policy. She asks whether a short prompt has to mean less knowledge.

In Anthropic's StockPilot workshop from Code with Claude 2026, the measured decomposition cut the inventory agent's system prompt from 402 lines to 15 lines, plus 400 lines of skills loaded on demand. A skill, in the workshop's framework, is a set of instructions the agent reads on demand. The workshop states the result directly: "The knowledge didn't shrink — 402 prompt lines became 400 skill lines." What changed is *when* that material is in context. In the first build cycle, participants find where `LEGACY_PROMPT` duplicates `notify-templates/SKILL.md`, swap to `SHORT_PROMPT`, and enable the `notify-templates` and `weekly-report` skills.